**Do I have to build a second client just so one Claude request in Java gets a 30-second limit?**

No second client is needed. The Anthropic Java SDK accepts a `com.anthropic.core.RequestOptions` object as the second argument to `create`, and a timeout set there covers that single request:

```java
import com.anthropic.core.RequestOptions;
import com.anthropic.models.messages.Message;
import java.time.Duration;

Message message = client
    .messages()
    .create(params, RequestOptions.builder()
        .timeout(Duration.ofSeconds(30))
        .build());
```

In this snippet, `client` is your existing `AnthropicClient` and `params` is the `MessageCreateParams` you built for the call. The value is a standard `java.time.Duration`. Without any custom setting, a non-streaming request times out after 10 minutes.